**Q: Which variables do I clear before a Docker Compose restore of self-hosted Claude Managed Agents? Short list, please.**

Four, for two different reasons:

```bash
unset ANTHROPIC_BASE_URL ANTHROPIC_API_KEY ANTHROPIC_AUTH_TOKEN
unset CMA_SANDBOX_WORKSPACE_KEEP
```

If the three `ANTHROPIC_` variables stay set, Compose passes their values to your server, and the server uses them for model calls. `CMA_SANDBOX_WORKSPACE_KEEP` is cleared because a value in your terminal can turn idle cleanup back on, and idle cleanup is something you turn off before a restore.

Run these in the terminal you'll use for the restore, and issue every `docker compose` command of the restore from that same terminal.